Anthropic Support does two things for an organization locked out of Claude admin access, meaning that none of its Owners or Admins can sign in. Once contacted from an Owner's or Primary Owner's email address, it verifies ownership of the organization, and it then helps the organization regain access. Correcting the single sign-on (SSO) configuration is left to the organization after that. This covers Team plans, Enterprise plans and Claude Console organizations.